The owner of a small engineering consultancy wants a second opinion on his LinkedIn advertising, but he worries that an automated tool might edit a live campaign or spend his money. The listing for LinkedIn Ads Optimizer – Automations.app, a Claude marketplace plugin, speaks to that worry directly. It says the plugin "Includes 12 evidence-first, read-only skills" and then states: "No account writes, uploads or spend." As Automations.app describes it, the plugin's 12 skills therefore do not write to his ad account, upload anything or spend money. The same limit shows up in individual skills: `linkedin-ads-action-plan` produces a read-only action plan, and `linkedin-ads-budget-bidding` reviews budgets without changing spend. If he later decides to alter a campaign, that edit has to be made outside the plugin.